**The two `require` lines for tracing the Anthropic Ruby SDK**

`require "anthropic"` and `require "opentelemetry/sdk"` are the pair of load statements that open a Ruby program tracing its Claude API calls with OpenTelemetry. The first brings in the Anthropic Ruby SDK, where `Anthropic::Client` lives. The second brings in the OpenTelemetry SDK, where `OpenTelemetry::SDK.configure` lives. A span is OpenTelemetry's record of one operation, and a tracer provider is the object that spans come from. Loading the libraries is the first step; registering the tracer provider follows, ahead of the first call that should be traced.

```ruby
require "anthropic"
require "opentelemetry/sdk"
```